**Q: I thought async tools meant that everything happens in the background, including advisor consultations. But my message seemed to sit there while the agent asked its advisor model. Is that right?**

Yes, that can happen. In Claude Managed Agents (beta, header `managed-agents-2026-04-01`), a thread keeps the status `running` for as long as it consults an advisor model, and a message that you send can wait until the advice arrives.

Advisors are supported in a session with async tools, but async tools don't apply to the advisor's own thread. The same holds for the thread of an outcome evaluation. Neither of those threads gets async tools just because the session has them.